**Text that occupies context without being counted as input**

Some text in a Claude API request can fill context window space while adding nothing to input tokens. One case is a brief paragraph that the API might place in the system prompt on its own. What triggers it is a `tools` array that contains the wait tool, the entry named `wait` that lets Claude pause for async tool results. The short text that the API adds to running and late tool results is different: those additions do count toward input tokens.